**`anthropic-version`, `anthropic-beta`, `x-api-key` and `content-type` in Claude Tag cURL calls**

`anthropic-version` is `2026-10-21` on cURL requests to the Claude Tag API, a beta for Claude Enterprise organizations only. It travels with `x-api-key` and `anthropic-beta` on every call, while `content-type` is added only when there is a JSON body. As cURL options, with the key read from `ANTHROPIC_API_KEY`:

```bash
-H "x-api-key: $ANTHROPIC_API_KEY" \
-H "anthropic-version: 2026-10-21" \
-H "anthropic-beta: experimental-claude-tag-2026-10-21" \
-H "content-type: application/json"
```

Dropping the `anthropic-beta` line makes every request return `404`, as if the endpoint didn't exist.